**Read-only attributes of `anthropic_federation_rule`**

`anthropic_federation_rule`, the resource in the public beta Anthropic Terraform provider that binds an external OIDC identity to Anthropic, exposes several read-only attributes. If `archived_at` is set, the rule is archived and rejects token exchange. The others are `id`, `issuer_name` (the issuer's display name at read time), `created_at`, `updated_at`, `workspace_ids`, and three actor IDs tagged `user_` or `svac_`: `created_by_actor_id`, `updated_by_actor_id` and `archived_by_actor_id`.